**Q: While Claude was writing a conversation summary for me, the reply to the last user message arrived. Now I'd have the summary block and that reply back to back, both as `assistant`. Do I need a filler user message between them?**

No filler is needed. With on-demand compaction on the Claude API (beta header `compact-2026-09-04`), two `assistant` messages in a row are fine in this situation, because the `compaction` block still comes first.

The summary covers only the messages in the compaction request. Any turn taken after you sent that request is outside it, so the turn follows the block unchanged. Your `messages` list becomes the block, then the reply that arrived during summarization, then the next `user` turn. Compaction in the background builds on this behavior.